Every morning, a script recreates the agents for a pub-quiz question writer, because they vanish whenever the office machine restarts the server overnight. Yesterday's half-finished quiz conversations disappear too, and the script can't bring those back.

The cause is the default storage of self-hosted Claude Managed Agents, the arrangement in which you run the server, its database, and the sandboxes. Until you set up a database, the server has none. It holds agents, sessions, session history, and similar data in memory, and any restart erases all of it.

Setting up a database for the server replaces the morning script. The server then stores agents, sessions, and their history there. One new habit comes with it: stored sessions stay in the database until you delete them, since the server never deletes a session because of its age.